A beta header on the Claude API grants access to experimental features and new model capabilities before they become part of the standard API. Keep-tail compaction, which summarizes older turns so that recent ones can be resent verbatim on select models, requires `compact-2026-09-04`. With the Python SDK, the value is listed in `betas`, where `history` is the conversation's message list:

```python
client = anthropic.Anthropic()
response = client.beta.messages.create(
    model="claude-opus-5-6",
    max_tokens=8192,
    betas=["compact-2026-09-04"],
    messages=history,
)
```